A support-ticket router makes Claude call a classification tool on every ticket so that the output always has the same shape. The developer turned on reasoning for ambiguous tickets, yet the logs never show any.

The cause is the forced call. Adaptive thinking normally lets Claude decide per request whether to reason, but when `tool_choice` forces a tool call in the Messages API, the response begins with that call and contains no thinking. Setting `thinking` to `{"type": "adaptive"}` doesn't change that for such a request. If reasoning before the call matters, the request shouldn't force the tool. In a tool loop, Claude can otherwise think before the first call, after any result, or not at all.

There is a second thing to check before switching models: some Claude models reject forced tool use.